"The priciest model must know the most recent things," reasons a developer building a gadget comparison chatbot. His users ask about phones and laptops that came out in late summer 2026, and he is about to choose Claude Fable 5.2 on price alone.

The figure to compare is the reliable knowledge cutoff, the date through which a model's knowledge is most extensive and reliable. It does not follow price. Claude Opus 5.6 and Claude Sonnet 5.6 both have a cutoff of October 2026. Claude Fable 5.2 and Claude Haiku 5.5 both have a cutoff of June 2026.

Products from August or September 2026 fall before the cutoff of Claude Opus 5.6 and Claude Sonnet 5.6 but after that of the other two models. If he still uses Claude Fable 5.2 or Claude Haiku 5.5, the chatbot should supply those product details in the prompt.